**Q: I'm starting my first Zoom REST API project with the Zoom plugin for Claude. Which environment variables should go in my `.env` file?**

The Zoom plugin (`partner-built/zoom-plugin` in Anthropic's knowledge-work-plugins GitHub repository) has a rest-api skill whose environment variables reference lists five standard `.env` keys for Zoom REST API integrations:

```
ZOOM_CLIENT_ID=
ZOOM_CLIENT_SECRET=
ZOOM_ACCOUNT_ID=
ZOOM_REDIRECT_URI=
ZOOM_WEBHOOK_SECRET=
```

Not every project needs all five. The client ID and client secret are always required. `ZOOM_ACCOUNT_ID` applies in Server-to-Server OAuth mode, `ZOOM_REDIRECT_URI` applies in User OAuth mode, and `ZOOM_WEBHOOK_SECRET` is needed if the integration receives events.